GitLab Duo Agent Platform is the part of GitLab's offering that handles AI agents. GitLab's listing on the Claude Marketplace says it lets teams orchestrate Claude-powered AI agents across the full software lifecycle. GitLab itself is described there as a unified DevSecOps platform on which developers, security teams and platform teams plan, build, secure and ship software.